Token counts for October 1 can still move until about November 7 in the legacy Claude Enterprise usage report. The window is measured from the month's end, not from the usage date: figures stay open to revision until roughly 7 days after the calendar month of the usage closes, as late events come in and reconciliation runs. This applies to values from the Claude API's `GET /v1/organizations/analytics/usage_report`, which requires a Claude Enterprise plan and a `read:analytics` key.